Picking a version 5 Haiku, Sonnet or Opus model for an app that reveals how Claude reasoned leaves seven choices on the Claude API. Haiku offers `claude-haiku-5-5`. Sonnet offers `claude-sonnet-5`, `claude-sonnet-5-5` and `claude-sonnet-5-6`, while Opus offers `claude-opus-5`, `claude-opus-5-5` and `claude-opus-5-6`. One timing difference affects the choice: `claude-sonnet-5-6` and `claude-opus-5-6` send the summary only when reasoning is finished. Each of the seven supports streaming thinking summaries.